**Zoom bot patterns that survive SDK changes on Linux**

A developer building a Zoom bot on Linux has to deal with APIs that change from one Meeting SDK version to the next. Common bot architectures, the patterns that stay stable across versions, and flexible ways of coping with API changes are collected in one document for this purpose. That document belongs to the partner-built Zoom plugin for Claude, found in the `anthropics/knowledge-work-plugins` repository on GitHub, and its title is "High-Level Scenarios for Meeting SDK Linux".